**Checking whether Vani by Zoho covers a need: a short guide**

*What is it, and where is it listed?* Vani by Zoho is a plugin for Claude, listed in the Claude marketplace at claude.com/marketplace/plugins/vani. The listing gives it three jobs: creating diagrams, visualizing workflows and managing Spaces in Vani. A Space is Vani's term for the workspace where content is built.

*If the need involves a database table,* look at the four tools with database in their names. They are `createDatabaseTable`, `createDatabaseTableColumn`, `createDatabaseTableRecord` and `createDatabaseTableQuery`. The plugin lists `createTable` as well, as a separate tool whose name does not mention a database.

*If the need involves a Space or the people in it,* the relevant names are `createSpace` and `createSpaceMembers`. Requests about a Space have two tools, `createSpaceRequest` and `acceptSpaceRequest`.

*If the need involves a team,* the plugin lists `createTeamMember` and, for requests, `createTeamRequest` and `acceptTeamRequest`.

*If the need involves an edition member or an external share,* one tool carries each phrase: `createEditionMember` and `createExternalShare`.

Taken together, the Space, team, member and sharing tools number nine, and the database tools number four. Of those thirteen names, eleven start with create. The two exceptions, `acceptSpaceRequest` and `acceptTeamRequest`, start with accept.